**Q: Exit conditions after a Managed Agents reconnect, C#? When do I skip reading the new stream entirely?**

Skip it in two situations:

1. The session is `terminated`.
2. The newest status event in the history is an idle other than `requires_action`, and neither a `user.message` nor a `user.define_outcome` event comes after it.

In both cases the new stream would send nothing that ends your loop, because a stream carries only later events. Reading it would leave the client waiting. Get the status from `(await client.Beta.Sessions.Retrieve(session.ID)).Status` and the history from `(await client.Beta.Sessions.Events.List(session.ID)).Paginate()`, and check both conditions before you enumerate the stream.